**The "before substantive work" rule for `advisor()`**

`advisor()`, the executor model's call to Claude's beta advisor tool, is placed before substantive work in Anthropic's suggested timing block for coding tasks. That means before writing, before committing to an interpretation and before building on an assumption. Orientation comes earlier still: if the executor has to find files, fetch a source or see what is there, it does so and then consults the stronger advisor model. Writing, editing and declaring an answer count as substantive, and orientation does not.